**What the agent writes to produce a reminder button**

To give a user a button that sends ACME Corp a reminder about a $5,000 invoice that is 15 days past due, the agent in the Claude Agent SDK email-agent demo outputs structured JSON. It picks the template `send_payment_reminder_acme`, words the button label, fills in the parameters and chooses the `primary` style. The demo's Actions Specification (v2) wraps such entries in one JSON object under the key `actions`.

```json
{"actions": [{"templateId": "send_payment_reminder_acme", "label": "Send payment reminder to ACME Corp for Invoice #2024-001", "params": {"invoiceNumber": "INV-2024-001", "amount": "$5,000", "dueDate": "December 15, 2024", "daysPastDue": 15}, "style": "primary"}]}
```